Message Bus and Shared State fill the last rows of the summary table in Anthropic's April 10, 2026 post on multi-agent coordination patterns. Message Bus, where agents publish and subscribe to events through a router, is listed for an event-driven pipeline with a growing agent ecosystem. Shared State, where agents read and write a persistent store directly, appears twice: once for collaborative research in which agents share discoveries, and once for systems that require no single point of failure.